**Architecture decision record: pacing a math-tutoring chat on the Claude API**

**Context.** Students send a mix of quick definition questions and multi-step proofs, and they wait for each reply. Effort controls how deeply Claude thinks, on models that expose the parameter. Our sweep across effort levels produced a mixed curve: proofs improved at the higher level and definitions did not.

**Decision 1: vary effort by user turn.** Routine turns use the lower level and proofs use the higher one. We use per-message effort, which keeps the cached prefix intact, after confirming that the form is accepted for our setup. Lower effort is also faster, which helps on the common turns.

**Decision 2: route by task type.** The interface already has separate "Explain" and "Prove" buttons, so the application knows which turns are hard. A classifier was the alternative. It would add its own cost and would sometimes misjudge a turn, and both count against the saving. We will reconsider it if free-form input replaces the buttons.

**Decision 3: trial an elapsed-time message.** Since wall-clock time matters here, we will tell Claude so and show how much time has passed. The clock goes in a new message after the newest user message, sent as a mid-conversation system message if the model accepts one. Editing `system` to refresh the time is ruled out. Anthropic's published runs finished sooner and cost less per task with this technique, at a small loss in score; those results are directional.

**Rejected: retrying failed answers at higher effort.** It doubles wall-clock time for any task that fails its first attempt.

**Validation.** Decisions 1 to 3 trade capability for cost and ship only after separate eval runs.